**GitHub requirement for Claude Code cloud sessions**

GitHub is required for two operations in Claude Code cloud sessions: cloning a repository in an Anthropic-hosted environment, and creating a pull request. An Anthropic-hosted environment is the default, where the session runs on infrastructure Anthropic manages. Self-hosted GitHub Enterprise Server instances are also supported, for Team and Enterprise plans. A repository on GitLab, Bitbucket, or another host can still reach a session as a local bundle, but the session can't push results back to that remote.